**Worked example: comparable company analysis with a skill and three MCP servers**

Comparable company analysis is a standard valuation method, and it is among the common financial workflows for which Anthropic released a set of pre-built skills for Claude. Analysts doing this work spend hours pulling financial metrics from multiple sources, applying the same valuation methodology and formatting outputs to meet compliance standards. Anthropic calls it repetitive, error-prone and exactly the kind of workflow that benefits from skills and Model Context Protocol (MCP) working together.

In the setup Anthropic described in December 2025, MCP servers provide access to external systems and the skill defines what to do with that access. The connections go to S&P Capital IQ, Daloopa and Morningstar for live market data. The workflow has four steps:

1. The skill identifies which data sources to query.
2. The MCP connections pull live financial data.
3. The skill applies the methodology and formats the output.
4. The skill validates the result against compliance requirements.

Anthropic tags three of these steps with the benefits it attributes to combining skills and MCP. Step 1 is discovery, where a skill encodes institutional knowledge about which sources matter for a task. Step 3 is orchestration, where an explicitly defined sequence makes a multi-step workflow predictable. Step 4 is performance, where the skill defines what "done" looks like in structure, level of detail and tone.

One skill working over three connections also shows the composability Anthropic describes. A single skill can orchestrate multiple MCP servers, a single server can support dozens of skills, existing skills can incorporate a newly added connection, and a refined skill works across every connected tool.